**Building `tool_result` blocks in Python**

A `tool_result` block returns a tool's output to the Claude API and names the call it answers through `tool_use_id`. Anthropic's Python inventory agent creates one for each `tool_use` block, collects them in a `list[ToolResultBlockParam]`, and appends the list as one user message. `RECORDS` is a dict of made-up records keyed by ID.

```python
results: list[ToolResultBlockParam] = [
    {
        "type": "tool_result",
        "tool_use_id": block.id,
        "content": RECORDS.get(str(block.input["id"]), "Not found"),
    }
    for block in response.content
    if block.type == "tool_use"
]
messages.append({"role": "user", "content": results})
```

An ID missing from `RECORDS` yields "Not found".